Custom spend limits, custom rate limits, and access control through user roles all came to Claude API developers in one Developer Console release on September 10, 2024. A team that wanted to cap spending at a level of its own choosing, or to manage access by assigning roles to users, could do so with the feature Anthropic added that day, Workspaces.